**Rust in Claude Code's `/claude-api` skill**

The `/claude-api` skill in Claude Code gained Rust in version 2.1.352. With that addition, when the project is a Rust project, the skill has Claude use the Anthropic SDK for Rust. It does this instead of suggesting cURL, which is what the change replaced for Rust projects.

```
/claude-api
```